**The literal path entry in srt**

`{ "path": "/work/*.env", "literal": true }` is the form Anthropic Sandbox Runtime (srt) offers, in place of a string, for naming a path and nothing else. Such an entry is never read as a pattern, whether or not the path exists, so it can deny a file that is not there yet in a folder that is not there yet. One limit applies on Linux: a `denyRead` for a path that does not exist when the command is wrapped hides nothing in that command, marked or not.

```json
"denyWrite": [{ "path": "/work/*.env", "literal": true }]
```